**Two tokens that are easy to confuse in an MCP tunnel install**

People deploying MCP tunnels on Claude Platform (research preview) with Docker Compose say "the token" for two different credentials.

**Workload Identity Federation tokens** belong to the programmatic-access path, where the setup component uses federation to fetch the tunnel token, generate certificates and register the certificate authority. These tokens last 1 hour by default and expire automatically. When setup has completed, you have no revocation step to perform.

**The tunnel token** is what the running stack needs. Of the long-running containers, only `cloudflared` receives it, as the environment variable `TUNNEL_TOKEN`. The compose file gives it no default, so export it before starting the stack, and again in every fresh shell or after a reboot.

With programmatic access, setup leaves the token and the tunnel domain in `data/`:

```bash
export TUNNEL_DOMAIN=$(sudo cat data/tunnel-domain)
echo "$TUNNEL_DOMAIN"
export TUNNEL_TOKEN=$(sudo cat data/tunnel-token)
docker compose up -d
```

The echoed domain should have the form `abcd1234.tunnel.anthropic.com`, and the proxy config has to be written before the last command.

Without programmatic access, both values come from the tunnel detail page in the Claude Console. Copy the **Domain** field. For the token, click the eye icon next to **Token** so that the Console fetches it, then click the copy icon:

```bash
export TUNNEL_DOMAIN=YOUR_TUNNEL_DOMAIN_HERE
export TUNNEL_TOKEN='eyJ...'
```

Certificates, the proxy config and the compose file follow in that path, and `docker compose up -d` comes last.